Editing the reusable agent object isn't necessary when just one Claude Managed Agents session should work with a different tool list or different MCP (Model Context Protocol) servers. Wait until that session's status is `idle`, then send the lists it should use as `agent.tools` or `agent.mcp_servers`. They replace the earlier values for this session alone and leave the agent untouched. The method is `sessions.update()`. It cannot attach other vaults of credentials, since `vault_ids` is set only at creation.